Letting space, form, color and composition carry the ideas, instead of paragraphs, is the aim of the principle called spatial expression. A companion principle, minimal text, holds that words are sparse, limited to essentials, never lengthy and treated as a visual element. Both shape the design philosophy, meaning an aesthetic worldview that design then expresses, which Claude is told to write by canvas-design, a skill in Anthropic's anthropics/skills GitHub repository.